Vambe set out to close a gap facing mid-sized businesses in Latin America, as described in the Claude Platform case study on the Chilean startup. Top-tier enterprise automation tools cost too much and are too complex for these companies, while basic software cannot keep pace with their growth. Their sales teams spend entire days on repetitive questions such as "What are your hours?", "Do you have this in stock?" and "How much does it cost?" instead of closing deals.